**Add > Domain for Claude Tag commands**

**Add > Domain**, on the page of a bundle that applies to a Slack channel, is one way to add a host as an allowed domain for Claude Tag. It serves specific hosts that a command such as `curl` calls through Agent Proxy, which blocks hosts that nothing allows. Each host is added as a domain that applies to the channel, and the result is tested in a new thread. A service that carries credentials belongs in a connector rather than in a domain entry.